If a format check that scores the same on every case is declared first as a binary metric, the eval report for a Claude app will headline a number that never moves. In the `/claude-api build-eval` workflow, order decides this: the report picks the earliest `kind: "binary"` entry in the `metrics` declaration of `_state.json`, falling back to the first entry of any kind. That pick is the headline metric, which `--verify`, the trajectory file, the lite report and the Summary tab all follow, so the most important metric goes first.